# Timeline: Claude Code beyond the terminal, September 29 to October 21, 2025

Claude Code is used from the command-line interface (CLI), from IDEs, on the web and through an SDK. In just over three weeks, each of these surfaces changed.

**September 29, 2025, version 2.0.0.** A native VS Code extension shipped, and the Claude Code SDK took a new name, the Claude Agent SDK. Users also gained Tab for toggling thinking (sticky across sessions), Ctrl-R for history search, `/usage` for viewing plan limits, `/rewind` for undoing code changes in a conversation, and the `--agents` flag for adding subagents dynamically. The `claude config` command was removed.

**October 4, 2025, version 2.0.8.** The IDE chat began accepting files and folders by drag-and-drop.

**October 17, 2025, version 2.0.22.** The IDE received a toggle to enable or disable thinking. For enterprises, this version added a managed allowlist and denylist for MCP.

**October 20, 2025, version 2.0.24.** Teleporting from Claude Code on the web to the CLI became supported. A sandbox mode for the BashTool, which runs shell commands, was released on Linux and Mac.

**October 21, 2025, version 2.0.25.** The legacy SDK entrypoint was removed. Developers were asked to migrate to the following package for future SDK updates:

```
@anthropic-ai/claude-agent-sdk
```

The SDK change therefore happened in two steps: the rename in 2.0.0 and the removal of the old entrypoint in 2.0.25. Thinking controls also arrived twice, as the Tab key in 2.0.0 and as an IDE toggle in 2.0.22.